About a fifth of the model's price per million input tokens: that is the most the input of one Claude Opus 5.5 request can cost when an app refuses anything above 200,000 tokens, since 200,000 is a fifth of a million. A company that wants to bound the input cost of each PDF summary gets this ceiling by setting an input token limit and sending Claude API requests only when `client.messages.count_tokens()` reports a number under it.